Environment signals in an `anthropic` Python SDK 0.x to 1.x upgrade come in two groups. The first reveals a Python 3.9 floor, which matters because 1.x requires Python 3.10 or later: `requires-python`, `python_requires`, `python-version`, `py39` or `3.9`, found in manifests, CI config, `tox.ini`, `noxfile.py`, `.python-version` or a `Dockerfile`. The second marks the dependency pins to change: `anthropic` entries in manifests and lockfiles, plus `httpx-aiohttp` and its other spelling `httpx_aiohttp`.